**`fallbacks` entries after a rate-limited model**

`fallbacks` lists the models that server-side fallback, a Claude API beta, can try after the requested model refuses. The list is not a way around congestion. If the model due to run next is rate limited or overloaded, the API runs none of the entries after it, and it does not pass along that model's 429 or 529 error. The response the caller gets is the refusal from the previous model, with the busy model named in `stop_details.recommended_model`.